Membership in the right organization decides your first move. A developer who belongs to a Claude Console organization that already has access signs in to the Claude Console and selects that organization. A developer with no such organization has to request access, and the Anthropic account team is the contact for that request. These are the two routes to self-hosted Claude Managed Agents.